Getting information about a shop and switching shops are the two shop-level actions named in the tool list of one Claude marketplace plugin. The first corresponds to the tool `get-shop-info` and the second to `switch-shop`. The plugin that includes them is Shopify, which is listed for building, managing and analyzing a Shopify store from Claude.